A test suite for a property management app's log checker passes as soon as the signature is valid. A reviewer asks how the checker knows that the signed statement describes this company's log rather than another's.

For the Access Transparency transparency log (beta, Claude Platform Compliance API), a signature answers only half of that. A valid signature from a key listed in Anthropic's published key fingerprints proves that the checkpoint, the signed statement of log size and root hash, came from Anthropic's transparency log service. What ties it to one organization is the origin line inside the signed checkpoint.

The checker needs a second test. It takes the organization UUID from the Claude Console's Organization page, derives `axt.anthropic.com/<organization UUID>`, and compares that string with the checkpoint's origin line. The expected value must not be read from an API response.